**Q: I've used hosted note-takers for years. What case does Minutes Conversation Memory make for keeping recordings on my own machine instead?**

A: The Minutes Conversation Memory listing in the Claude marketplace makes two arguments for local ownership. The first concerns control: "When a cloud memory tool gets acquired or subpoenaed, your recordings aren't theirs to hand over." Recordings kept by Minutes stay on your machine, so a cloud vendor does not hold them. The second concerns longevity: "No vendor to outlive — ten years from now, `grep` still works on your corpus." That claim rests on the format. Minutes saves plain markdown in `~/meetings/`, and `grep`, the command-line text search tool, can search plain text files directly.